# Code review: a helper script built on the `ant` CLI

The script under review uses the Anthropic CLI (`ant`) to inspect Managed Agents agents and to generate shell completion.

```sh
FIRST=$(ant beta:agents list --transform id -r | head -n 1)
MSG=$(ant beta:agents retrieve --agent-id bogus --transform-error error.message -r)
ant @completion pwsh
```

**Line 1.** Choosing `--transform id -r` is right, because a list endpoint then emits plain IDs, one to a line, ready for `xargs` or a variable. The pipe to `head` is unnecessary, though. `ant` bounds results itself with `--max-items N`. The rewrite below also adds the lookup of that agent's versions, one JSON line each:

```sh
FIRST=$(ant beta:agents list --transform id -r --max-items 1)
ant beta:agents:versions list --agent-id "$FIRST" --transform '{version,created_at}' --format jsonl
```

**Line 2.** The flag is correct: `--transform-error error.message -r` shapes a failed response just as `--transform` shapes a successful one. The capture is the problem, since `$(...)` collects stdout only. Before `ant` 2.17.0 the error message was printed to stdout, so `MSG` would be filled. Starting with 2.17.0 the message goes to stderr, alongside the method, URL and status that already went there, and this capture misses it. The script should read stderr on 2.17.0 or later.

**Line 3.** Quotes are missing. PowerShell reads an unquoted `@completion` as a variable and drops it, so `ant` never receives the argument. The fixed form is:

```sh
ant '@completion' pwsh
```

The same command accepts `zsh`, `bash` or `fish` in place of `pwsh`.